**Getting a configuration error after enabling a member on my Claude browser driver. The name is spelled correctly. What else could it be?**

Check whether your class actually implements that member. In the beta browser toolset of Anthropic's Python and TypeScript SDKs, a member is a single browser action, and your driver is the `BetaAbstractBrowserToolset20260801` subclass that performs it. Setting `enabled` in `configs` for a member the class doesn't implement is a configuration error. Either implement the member or remove it from `configs`.

One exception exists: a class that overrides `execute` doesn't get this error, because the SDK then counts every member as implemented. Don't use that as a workaround. The override also causes Claude to be offered every member that's on by default, including those your driver can't serve.